Ingrid builds an editor plugin that acts as a Model Context Protocol (MCP) client. It fires a suggestion request on every keystroke, asks again for text it looked up seconds earlier, and throws an error whenever a reply lacks a match count.

MCP's recommendations for clients that use completion, the `completion/complete` method for argument suggestions, cover all three symptoms. Clients SHOULD debounce rapid completion requests, which means collapsing a burst of typing into fewer calls. They SHOULD cache completion results where appropriate, so repeated lookups can reuse an earlier answer. They SHOULD also handle missing or partial results gracefully. That last point explains Ingrid's error: `total` and `hasMore` are optional fields in a completion result, so her plugin has to keep working when a server omits them.